**Q: Am I right that Claude, when connected to Productive, can only see and do what my own Productive account is allowed to?**

That matches what Productive states on its Claude marketplace listing. The listing says: "Claude works with your live data and respects the same permissions you have in the app." Two points follow from that sentence. The permissions that apply through the Productive connector are the ones you already hold in the Productive app, and the data Claude works with is your live Productive data. The listing also says that each user connects with their own Productive login and that the connection authorizes access only to that account.